# How to run srt-proxy behind a parent proxy

`srt-proxy` is the standalone HTTP proxy of Anthropic Sandbox Runtime. A separate process, the decider, rules on each request it would forward. The `--parent-proxy` flag sends the allowed traffic through another proxy, the parent.

```sh
# fd 3: lifeline, fd 4: listening socket, fd 5: decider socket, fd 6: CA pipe
srt-proxy --lifeline-fd 3 --listen-fd 4 --decider-fd 5 --ca-fd 6 \
  --parent-proxy <url> --parent-proxy-token-file <path>
```

1. **Pass `--ca-fd`.** It supplies the TLS-termination CA. Every request would be refused without it, so the proxy does not start.
2. **Check the runtime.** On Bun the flag needs 1.4.4 or later, and for a compiled executable that means the Bun that built it. An older Bun brings a refusal to start with exit code 2.
3. **Make the parent block private addresses.** The parent receives the host's name, which srt-proxy neither resolves nor checks.
4. **Set up trust.** Certificates are verified on both hops. Any private authority that the parent uses, for its listener or for decrypting traffic, belongs in `NODE_EXTRA_CA_CERTS`. A parent that decrypts can see the decider's credentials.
5. **Store the token in a regular file.** A pipe is not accepted. The file is read for each tunnel, and the token goes only to the parent, as `Proxy-Authorization: Bearer`.
6. **Renew by renaming.** Rename a new file over the old one, because a request that reads a half-written file fails. A bad file at start produces a warning on stderr, and requests get a 502 until the file holds a token.

Once running, each allowed request has the decider's header edits and credential applied and then leaves in a CONNECT tunnel through the parent. No route bypasses the parent: a down parent has no fallback, `NO_PROXY` is ignored, and plain HTTP is refused.